An experienced manager is about to take over a group whose daily work has been transformed by AI agents. He has not shipped code in years and wonders how he could lead people whose job he no longer recognizes.

Fiona Fung, Director of Engineering for Claude Code and Claude Cowork, described her approach at Code w/ Claude SF 2026 under the principle of keeping the team as flat as possible. When she joined Claude Code, she wanted every manager to start as an individual contributor (IC), learn to be an effective engineer on the team by shipping, and understand what it is like to be an engineer at Anthropic. The team had one overall mission across Claude Code and Claude Cowork. Managers supported pods of work, which are small sub-teams, while keeping the team agile so people could move to where the work was.